To fetch the Compliance API's Activity Feed in a Claude Models on Google Cloud (Anthropic managed) organization, take the base URL without the workspace, append `/v1/compliance/activities`, and authenticate with Google Cloud credentials. Such an organization makes no Admin API key and no Compliance Access Key. Its one setup step is switching on the **Compliance API** toggle on the Compliance page, after entering the Claude Console by way of the Google Cloud console with the IAM role `roles/claude.admin`.